**I assumed anything our bootstrap server pushes to Claude Desktop takes effect right away. So why are people being asked to approve Vertex settings?**

That assumption doesn't hold for every key. Claude Desktop on 3P marks these Vertex keys, among others, as "consent required":

- `inferenceVertexBaseUrl`
- `inferenceVertexOAuthClientId`
- `inferenceVertexWorkforceAudience`
- `inferenceVertexWorkforceUserProject`
- `inferenceVertexWorkforceOidc`

If a bootstrap server (the server that returns configuration to the app) delivers one of them, the value applies only after the user approves it. The exception is when machine-scoped device management set that server's address. The `trustBootstrapDelivery` key overrides this default behavior. Setting the same keys in an MDM profile, the local configuration file or the Enterprise Admin Console requires no approval at all.